**Identifying which institution is asking Anthropic for records**

Records may be sought from Anthropic on behalf of different kinds of official bodies, and the emailed request should state which one is asking. Whether it is a court, a department, an authority or an agency, its name belongs in the message. This is part of the information Anthropic requests with every law enforcement request, a route open to law enforcement agents authorized to gather evidence in connection with an official investigation.